An old prompt for a patent prior-art search tool contains the sentence "hold all findings for the final response." It was written when the model in use commented after nearly every query and attorneys found the chatter distracting. Running on Claude Fable 5.1, the tool now works through long searches in near silence, and the developer plans to append a request for commentary.

The old sentence should be deleted first. Some earlier Claude models gave frequent updates while working, and lines like this one were written in response. Claude Fable 5.1 already writes fewer user-facing updates during long tool-calling turns than Claude Fable 5, and such an instruction suppresses its narration. Remove every line of that kind before adding anything new. A short system prompt line that requests updates comes afterward, and only if the attorneys still want more than they get.